A platform team's last outage review went badly. The timeline came from people's recollections, the cause was one sentence pointing at a single deploy, and the person who shipped it felt accused. The staff engineer drafting the next one with Claude Cowork wants to avoid all three problems.

Three wording choices in the prompt address them. Asking Claude to reconstruct the sequence of events with timestamps, and not merely to summarize, means the timeline is built from evidence instead of memory. Asking for the root cause and the contributing factors as separate items forces a real causal chain instead of a single scapegoat line. Stating the tone keeps the language on system behavior, so the document survives review. One sentence does that: "Be blameless: describe what the system did, not who made a mistake."